**Turns that end with `Request timed out` after a timeout was shortened**

A Claude Code turn can end with `Request timed out` when the first attempt and every retry give up before a Claude apps gateway has started streaming its response. Retrying doesn't help in that case, since a retry that has to wait equally long expires the same way. One cause is an `API_TIMEOUT_MS` value lowered to get quicker retries. Lowering it is allowed, provided the number remains larger than the gateway's time to first byte on streaming responses.